The JSON example of a multi-select enum with titles in SEP-1330, the Model Context Protocol (MCP) elicitation proposal created 2025-08-11, places `const`/`title` pairs under `anyOf` inside `items`:

```json
{
  "type": "array",
  "title": "Color Selection",
  "description": "Choose your favorite colors",
  "minItems": 1,
  "maxItems": 3,
  "items": {
    "anyOf": [
      { "const": "#FF0000", "title": "Red" },
      { "const": "#00FF00", "title": "Green" },
      { "const": "#0000FF", "title": "Blue" }
    ]
  },
  "default": ["Green"]
}
```

The proposal's TypeScript type `TitledMultiSelectEnumSchema` uses `oneOf` at that position, so example and type differ. SEP-1330 is a historical record, and the current specification settles authoritative requirements.